# Accepted or refused? Judging proposed budget updates

In Claude Managed Agents (beta), a session's budget is a cap on its list cost, set in the field `max_list_cost`. The amount is in cents, so "500" means $5. Java and PHP spell the field `maxListCost`, and C# and Go spell it `MaxListCost`.

Consider a session created with a cap of "1000" ($10) that has consumed $6.40 of list cost so far.

| Proposed update | Outcome | Reason |
| --- | --- | --- |
| `max_list_cost` "2500" | Accepted | It exceeds the consumed cost. |
| `max_list_cost` "800" | Accepted | A cap may go down, and $8 is above $6.40. |
| `max_list_cost` "640" | Refused | Equal is not strictly greater. |
| `max_list_cost` "500" | Refused | It is below the consumed cost. |
| `"budget": null` | Accepted | The budget is removed for good. |

The second row shows that a new value is compared with what the session has consumed, not with the old cap.

The last row changes every later answer. A non-null `budget` (`Budget` in C# and Go) is accepted only while the session has a budget, so after removal even "2500" is refused. A session that was created with no budget is in the same position from the start.

Had this session reached its cap and paused, either kind of accepted update would resume the paused work automatically. The two differ in what follows. After a replacement the session runs under the new limit, and after a removal it can never be given one again. Replacement is the choice when the work should continue with a ceiling still in place.